A wedding seating-chart tool asks Claude Opus 5.6 to place 180 guests around feuds, allergies and plus-ones. Couples watch a blank panel while the model reasons, and some assume the tool froze.

Thinking titles on the Messages API fill that gap. A thinking title is a short status line that says what Claude is working on, and titles stream while Claude thinks. To turn them on, stream the request and set `thinking.display` to `"titles"`. The feature is in beta, so every request also has to send the `thinking-display-titles-2026-12-01` beta. In the Python SDK, these two arguments go into `client.beta.messages.stream(...)`:

```python
betas=["thinking-display-titles-2026-12-01"],
thinking={"type": "adaptive", "display": "titles"},
```

Both lines are needed. A request that sets `"titles"` without the beta header gets a 400 error.